Admin status in each linked organization is the requirement for the person who accepts Anthropic's Platform Zero Data Retention terms for organizations linked in the Verification Portal. Three platforms are exempt. The person doesn't have to be an admin of linked organizations on Claude Platform on AWS, Claude Models on Google Cloud (Anthropic managed), or Microsoft Foundry. For every other linked organization, the admin requirement holds.